**Before and after: Sarah Kummerfeld on research at the Garvan Institute**

In Anthropic's customer Q&A with the Garvan Institute of Medical Research, Chief Scientific Officer Professor Sarah Kummerfeld repeatedly contrasted earlier practice with what she saw at the time of the interview. The table sets her comparisons side by side, and every entry is her claim.

| Area | Earlier | At the time of the interview |
|---|---|---|
| PhD work | A student typically did all the work and wrote every line of code, which took a long time. | With Claude, students managed a team of agents and were "essentially becoming managers." |
| Large-scale analysis | Some analyses were beyond what people could do themselves. | Claude was changing work from the most basic tasks up to those analyses. |
| Crossing disciplines | A human expert had to be found in every field. | Claude let one person interrogate knowledge from all those fields. |
| Protein structure prediction | Twenty-five years earlier, machine learning reached about 60% accuracy. | Structure could be predicted with machine learning, without doing an experiment. |

The level at which people think comes up more than once in her account. Students directing agents could be a lot more productive, get into the science and come up with hypotheses in a way that was not possible before. Already-technical staff, being much more efficient, could likewise approach problems at a higher level.

The third row concerns breadth. Kummerfeld observed that research becomes very focused very quickly, and she said Claude was making it more interdisciplinary by opening areas well out of a researcher's wheelhouse. The last row draws on her own career, since she had worked on protein structure prediction herself, and it refers to machine learning models generally, not to Claude.